After a large cleanup of old product photos in a Claude project went wrong, Oleg tries to reconstruct it from the audit log. The merchandiser says she asked to remove far more files than he can find individual entries for.

The gap has its own record in the Compliance API activity feed (`GET /v1/compliance/activities`). When a bulk request to delete files from a Claude project fails with more files requested than were individually recorded in the audit log, the feed contains `claude_project_file_bulk_deletion_audit_truncated` (object `ClaudeProjectFileBulkDeletionAuditTruncated`).

Along with `claude_project_id`, it holds two numbers: `requested_count`, the total number of files the request asked to delete, and `audited_count`, the number of files that received an individual audit record. In Python, Oleg computes how many have no entry of their own:

```python
unrecorded = activity["requested_count"] - activity["audited_count"]
```